Where can a developer pass retrieved documents as `search_result` blocks to both direct Messages API calls and Managed Agents? Three platforms list the feature as available for the pair, with all Claude models covered. One is Claude Models on Google Cloud in its Anthropic managed form. Another is Claude Platform on AWS, and the third is the Claude API itself. The Google managed offering on Google Cloud and Amazon Bedrock belong to a separate group, where only the Messages API is listed.